**Q: I've always understood that cutting Claude API cost means going down a tier. Is there any other direction?**

Yes: forward within the same tier. If the workload runs a model a generation or two behind the current one in its tier, updating the model string can be the cheapest lever, so check this before stepping down. In Anthropic's published runs the cheapest upgrade was often the new model at a lower effort setting.

Savings are not guaranteed. On a coding benchmark, Claude Fable 5.2 at its default effort cost more per solved task than Claude Fable 5.1, and on one research benchmark Claude Fable 5.2 cost less per task but scored lower. Measure the upgrade on your own workload before counting it as a saving.